# Choosing a Permission Policy for a Managed Agents Tool

When you create an agent through the Claude API's beta endpoint `POST /v1/agents` (header `anthropic-beta: managed-agents-2026-04-01`), built-in tools are adjusted one at a time in the `configs` array of the `agent_toolset_20260401` entry in `tools`. Each override identifies its tool through a required `name`, such as `"bash"`, `"edit"`, `"read"`, `"write"`, `"glob"`, `"grep"` or `"web_fetch"`; repeating that string in `type` is optional. Two optional fields then answer separate questions.

**Should Claude have this tool at all?** That is the job of `enabled`, a boolean or null. Setting it to `false` makes the tool unavailable, and the value overrides the `default_config` setting.

**Who approves its calls?** That is the job of `permission_policy`:

| What you want | Policy |
|---|---|
| Calls run with no confirmation from the user | `{"type": "always_allow"}` |
| A user confirms each call before execution | `{"type": "always_ask"}` |
| The server rules on each call separately | `{"type": "auto"}` |

Before picking `auto`, know its possible outcomes. The server weighs the tool, the call's input and the session content so far. A call it judges safe is allowed, and one it judges high-risk is denied. When it cannot reach a judgement, the call evaluates to ask. For some causes an unjudged call evaluates to deny instead, for example when the organization is out of credits or has reached a spend limit. An application using `auto` can therefore still meet both confirmation requests and denials.

Policies can differ between tools in the same agent:

```json
"configs": [
  { "name": "grep", "permission_policy": { "type": "always_allow" } },
  { "name": "edit", "permission_policy": { "type": "always_ask" } },
  { "name": "bash", "permission_policy": { "type": "auto" } }
]
```